**Shaping a response: streaming, typed values and server-side tools**

Claude for Foundation Models, a beta Swift package for the OS 27 betas, plugs Claude into Apple's `LanguageModelSession`. Three features determine how an answer is delivered, what form it takes, and what the model can draw on.

Streaming delivers an answer incrementally. `streamResponse(to:)` yields a sequence in which every element is a cumulative snapshot, meaning the response so far rather than only the newest piece.

```swift
let stream = session.streamResponse(to: "Summarize today's top science stories.")
for try await partial in stream {
  print(partial.content)
}
```

Structured output returns a Swift value in place of free text. A type marked `@Generable`, with `@Guide(description:)` on its properties, is named in the `generating:` argument, and `response.content` holds a value of that type. The chosen model's capabilities must include structured output; every compiled-in model constant qualifies.

```swift
@Generable
struct Trip {
  @Guide(description: "Destination city") var destination: String
  @Guide(description: "Length in days") var days: Int
}

let response = try await session.respond(to: "Plan a trip to Tokyo.", generating: Trip.self)
```

Server-side tools are web search, web fetch and code execution. Anthropic's infrastructure runs them within a single round-trip, and they are configured on the model through `serverTools:`. They should not be confused with the framework's `tools:` array, whose client-side tools the framework invokes on the device.

```swift
let model = ClaudeLanguageModel(
  name: .sonnet5,
  auth: auth,
  serverTools: [.webSearch(maxUses: 5), .codeExecution]
)
```

Both `.webSearch` and `.webFetch` take an optional `maxUses` and a `domains:` filter. The filter defaults to `.unrestricted`; the alternatives are `.allowing([...])` and `.blocking([...])`.